**With multiagent orchestration in Claude Managed Agents, my understanding is that the specialists run at the same time and see the same files. Correct? And can I tell afterwards who did what?**

That's correct on both points, and the work is traceable. In multiagent orchestration, which Anthropic announced as a public beta on May 6, 2026, a lead agent divides a job and delegates the pieces to specialist agents. Those specialists work in parallel, and they do so on a shared filesystem. To see which agent was responsible for which action, use the Claude Console, where you can trace which agent did what.